**Porting Bedrock code from Python to TypeScript: the region changes**

A region kept in `~/.aws/config` is honored by the Python `AnthropicBedrock` client but ignored by the TypeScript one in `@anthropic-ai/bedrock-sdk`. After a port, calls to Claude on Amazon Bedrock's `bedrock-runtime` endpoint can therefore end up in another region: TypeScript checks `AWS_REGION` and then falls back to `us-east-1`. To keep the intended region, export that variable or set the constructor option `awsRegion`.

```typescript
import AnthropicBedrock from "@anthropic-ai/bedrock-sdk";

const client = new AnthropicBedrock({ awsRegion: "us-west-2" });
```